**Cheat sheet request: zero-based or one-based?**

*Writing unit tests for a citations parser. Which numbers in Claude's citations start at 0 and which at 1?*

Only PDF page numbers start at 1 in the Claude API's citations feature. Everything else starts at 0:

| Index | Applies to | Starts at |
|---|---|---|
| Page number range | PDF documents | 1 |
| Character index range | Plain text documents | 0 |
| Content block index range | Custom content documents | 0 |
| Document index | All documents in the request | 0 |

One citation to a PDF therefore mixes both conventions: the first page of the first document is page 1 of document 0. Add tests for range ends as well, because the end values for pages, characters and content blocks are all exclusive.